The two Google Cloud offerings differ in the APIs listed for multi-tool Claude responses. The Google managed variant of Claude Models on Google Cloud shows parallel tool use through the Messages API alone, as do Microsoft Foundry, Amazon Bedrock, and Amazon Bedrock (bedrock-runtime). The Anthropic managed variant has a second route, which it shares with the Claude API and Claude Platform on AWS. That route is in beta, applies to all models, and is Managed Agents.